By default, an agent in Claude Managed Agents is blocked for as long as a tool call takes. If it launches a deploy that needs several minutes, it can't reply to you or write a release note until the deploy ends. The feature that removes this wait is called async tools, currently in beta: with it turned on, the conversation and the agent's other work continue during slow calls.